**From meeting ID to processed media frames with Zoom RTMS**

Getting live media out of a Zoom meeting through Real-Time Media Streams (RTMS) takes five steps in the Zoom plugin's example:

1. Optionally start RTMS over the REST API with `triggerRTMSStart(MEETING_ID)`.
2. Wait for the `meeting.rtms_started` webhook with `waitForRTMSWebhook(MEETING_UUID)`.
3. Connect using `ResilientRTMSConnection`.
4. Run messages from `mediaWs` through `parseMediaFrame` and then `processMediaFrame`.
5. Handle graceful shutdown.

Together these make up the "Complete Resilient Bot Example" in Anthropic's knowledge-work-plugins repository.

```javascript
const rtmsInfo = await waitForRTMSWebhook(MEETING_UUID);
const rtms = new ResilientRTMSConnection(rtmsInfo, config);
await rtms.connect();
```